**I'm new here and want a second workspace on Claude Platform on AWS, plus a better name for the first one. Where do I do that?**

There are three places, and each one lets you create, rename, and archive workspaces on Claude Platform on AWS:

- The **Workspaces** page in the AWS Console.
- The workspace endpoints of the Admin API, which suit scripted setup.
- The **Workspaces** page in the Claude Console, provided that you signed in with the Admin role.

So for your two tasks, any of the three works. Note the role condition on the Claude Console route: Admin is one of two Claude Console roles, the other being Developer, and creating, renaming, or archiving there calls for Admin.